**Controlling what Claude can do in Google Cloud through Claude Tag**

To widen or narrow what Claude can do on Google Cloud APIs through a Google Cloud identity connected in Claude Tag's federated agent access, change IAM grants. An admin looking for an OAuth scope option won't find one, because the scope is fixed. Each token exchange for that identity requests a single value, which Google Cloud APIs accept while leaving the access decision to IAM. That value is `https://www.googleapis.com/auth/cloud-platform`.